**Ineligible features under Legacy ZDR and EFS ZDR**

A feature marked "No" for zero data retention (ZDR) is one whose data falls outside the organization's arrangement, whether that is Legacy ZDR or Enterprise Frontier Safeguards ZDR (EFS ZDR, in beta). Whatever the feature handles is kept under that feature's own documented retention policy. The Files API is an example: files stay until they are explicitly deleted or reach their configured expiration. Unless the Details entry for the feature says otherwise, do not rely on the Claude API to block it.